**Q: I write for several brands on Bluesky. Which part of Bluesky Posts Skills by Automations.app settles which account and voice I'm working with?**

Use `bluesky-account-identity-brief`. This skill in the Bluesky Posts Skills plugin by Automations.app pins down five things: the correct Bluesky handle, the DID (decentralized identifier), the account identity, the audience and the brand voice. It is meant to come first, before drafting or reporting begins. For someone who handles several brands, that means fixing the right account details and voice for one brand and only then writing its posts or reporting on them.